Subsections D and E close the protocol Background in the clinical-trial-protocol skill of Anthropic's healthcare plugin. Rationale for Current Study Intervention explains biological plausibility, supporting evidence, what is novel (first in indication, new dose or regimen, new population) and why the design was chosen: randomized controlled trial (RCT) versus single-arm, comparator and duration. Similar Clinical Trials and Lessons Learned identifies 3-5 trials from Step 1 research by NCT number, title, sponsor, design, N and key results, then states their lessons and how the current study differs.